**Q: A teammate needs to try the Claude API this afternoon. Can I email him my key? I'm also opening a support ticket with Anthropic and figured I'd paste it in so they can look at my account.**

Please do neither. Treat a Claude API key the way you treat a personal password and never share it. If your teammate needs access to the Claude API, he should obtain a key of his own.

The support ticket is no exception. Keep the key out of public discussions, emails and support tickets, including messages exchanged only between you and Anthropic. Describe your problem in the ticket without including the key itself.